Every Friday, the two developers of a veterinary clinic booking app skim a handful of agent transcripts by eye. They started after realizing that a pet owner's message could tell the agent to forward the client list to a stranger, and that their permission policies, which decide each tool call before it runs, would allow the send.

Their agents run on a self-hosted Claude Managed Agents server, so risk detection can replace the Friday sampling. Once it is turned on, Claude reviews the agents' sessions every day, alerts the team to high-risk behavior, and can pause risky agents automatically. It suits this worry because it examines what an agent actually did, including actions that a permission policy let through. The reviews are calls to Claude Haiku 5.5, which can miss risky behavior or flag a session by mistake.